**FAQ: gateway credentials for a self-hosted Claude Managed Agents server**

*My gateway takes ordinary Claude API requests and one long-lived credential. Which variables do I set?*
Leave the provider at its default, `anthropic`. Put the gateway's address in `ANTHROPIC_BASE_URL`, and put its credential in `ANTHROPIC_API_KEY` or `ANTHROPIC_AUTH_TOKEN`.

*I set `ANTHROPIC_AUTH_TOKEN`. Why does the gateway receive a different key?*
`ANTHROPIC_API_KEY` is probably still present, and the server sends it instead. Delete it in the same change that adds the token. It lives in `.env` on Docker Compose and in the `cma-server-upstream` Secret on Kubernetes. That Secret has another name when the server values file has `earlierNames: true`.

*Can I export the variables in my terminal for Docker Compose?*
No. They belong in `.env`. Values in your shell override that file, so clear them for every `docker compose` command:

```bash
env -u ANTHROPIC_BASE_URL -u ANTHROPIC_API_KEY -u ANTHROPIC_AUTH_TOKEN docker compose up -d
```

*With `inference.provider` set to `gateway`, where does a long-lived key go?*
It goes in an environment variable. The settings file holds the variable's name and never the key itself:

```yaml
inference:
  credentials:
    supplier: env
    env: { var: LLM_GATEWAY_KEY }
    send_as: { header: x-api-key }
```

*Is `send_as` required?*
No. It names the header that carries the key. When it is left out, the server sends `Authorization: Bearer <key>`.

*When must that key be in place?*
On Kubernetes, add it to the same Secret ahead of `helm install` or `helm upgrade`, since a new server pod doesn't start while the key is missing. In the Compose stack, pass the variable to the server.